**A 35% drop in top-20-chunk retrieval failures**

Retrieval failures, measured on the top 20 chunks returned, fell by 35% on average over every data source that Anthropic tested, according to the Claude Cookbook's contextual retrieval guide of September 13, 2024. The change behind the improvement was giving each chunk of a document some relevant context before turning it into an embedding. That method for Retrieval Augmented Generation (RAG) systems is named Contextual Embeddings.